**Worked example: filling in a support sheet for a library built on the Claude Messages API**

A developer maintains a library that wraps the Messages API, Anthropic's interface for prompting Claude models directly. She wants a short sheet that tells users where the underlying API is offered and what its data handling status is. She works through it row by row.

She starts with Microsoft Foundry. The Messages API is available there for all models, so the row needs no model footnote.

Google Cloud takes two rows, since Claude Models on Google Cloud exists as Anthropic managed and as Google managed. Both get the same entry.

AWS takes three: Claude Platform on AWS, Amazon Bedrock, and Amazon Bedrock (bedrock-runtime). The Claude API completes the set.

| Platform | Messages API status | Models |
| --- | --- | --- |
| Microsoft Foundry | Available | All |
| Claude Models on Google Cloud (Anthropic managed) | Available | All |
| Claude Models on Google Cloud (Google managed) | Available | All |
| Claude Platform on AWS | Available | All |
| Amazon Bedrock | Available | All |
| Amazon Bedrock (bedrock-runtime) | Available | All |
| Claude API | Available | All |

Below the table she adds two lines about data handling. The first says that the Messages API is eligible for HIPAA readiness. The second says that standard calls for generating Claude responses are eligible for zero data retention, with restrictions applying to Covered Models, Anthropic's term for the models under those restrictions. She notes that both lines apply to `/v1/messages`.